A neighbor deliberately took a farmer's tractor without asking during harvest week and returned it with a bent axle. The farmer got the machine back and asks a lawyer whether a claim remains. The claim-chart skill in Anthropic's litigation-legal plugin includes a template for trespass to chattels, based on Restatement (Second) of Torts §§ 217 and 218.

Three baseline elements apply: the plaintiff's possessory interest in the chattel (here, the tractor), the defendant's intentional interference with the plaintiff's use or possession, and actual damage. The template names three forms of actual damage: dispossession, impairment of condition, and deprivation of use. The bent axle would map to impairment of condition and the lost week to deprivation of use. The lawyer still confirms the list against the jurisdiction's pattern jury instruction or governing statute, which controls over the baseline.